**`create`: new files from the Claude text editor tool**

`create` is the command of the text editor tool (`str_replace_based_edit_tool`) in the Claude Messages API that makes a new file with specified content. It has three parameters. `command` must be `create`, `path` gives the location where the new file should be created, and `file_text` holds the content to write. The tool is client-side, so the application writes the file in its own environment.

```json
{
  "type": "tool_use",
  "id": "toolu_01A09q90qw90lq917835lq9",
  "name": "str_replace_based_edit_tool",
  "input": {
    "command": "create",
    "path": "test_primes.py",
    "file_text": "import unittest\nimport primes\n"
  }
}
```